Every Friday, a platform engineer at a pet-grooming scheduling company runs a homemade audit that lists recently created Claude workspaces and messages anyone who forgot to choose the company's Amazon S3 bucket.

A rule applied at creation fits better than a weekly reminder. Enterprise Frontier Safeguards (EFS), which is in beta and available under the organization's agreement with Anthropic, offers customer-owned storage, which keeps a workspace's Sealed Safety Data in a bucket in the customer's own cloud account. A policy for new workspaces can require customer-owned storage for every new workspace that keeps Sealed Safety Data.

The requirement concerns new workspaces. For one that already exists, the engineer selects the bucket under **Sealed Safety Data storage** on its Data retention page in the Claude Console, or attaches it through the Admin API. Either way, the change doesn't take effect right away.